**Q: Is DCR safer than URL-based client IDs for MCP clients that only redirect to localhost? And should my server treat those clients differently?**

In a localhost redirect scenario the risks are the same. SEP-991, a Model Context Protocol (MCP) proposal created 2025-07-07, states that Client ID Metadata Documents (JSON client descriptions hosted at an HTTPS `client_id` URL) carry the same risks there as Dynamic Client Registration (DCR). The danger is localhost impersonation, where an attacker binds to the legitimate client's port and intercepts the authorization code. Fully mitigating it is outside the proposal's scope.

As for treatment, servers SHOULD display additional warnings for localhost-only clients. SEP-991 has Final status and is a historical record; later changes appear in the current MCP specification.